A freelance journalist makes charts in matplotlib and wants a consistent way to finish each one: remove the box drawn around the plot and export an image file for her editor.

The line, bar and histogram patterns in the data-visualization skill, from the `data` plugin in Anthropic's knowledge-work-plugins repository, share a finishing routine. Each hides the top and right spines, the border lines of the plotting area. Each then calls `plt.tight_layout()` and saves with `dpi=150` and `bbox_inches='tight'`.

```python
ax.spines['top'].set_visible(False)
ax.spines['right'].set_visible(False)

plt.tight_layout()
plt.savefig('bar_chart.png', dpi=150, bbox_inches='tight')
```

The save calls differ only in file name: `trend_chart.png` for the line chart, `bar_chart.png` for the bars and `histogram.png` for the histogram.